Bruno, the Claude marketplace plugin for discovering, inspecting, editing, and running Bruno API collections, includes a connector. That connector shares the plugin's name, Bruno, and it runs on the user's computer. It is the component shown under "What's included" on the plugin's marketplace listing.